**Creating a Zoom user and their first meeting in one operation**

Provisioning a Zoom user and scheduling that user's first meeting can run as one sequence that uses the Zoom plugin's zoom-rest-api skill twice, for users and then for meetings. The order is: obtain an access token, create a type 2 (Licensed) user via `autoCreate`, which activates at once, poll only if the user is not `active`, and create the meeting. In the Zoom plugin from Anthropic's knowledge-work-plugins repository, this sequence is `provisionUserWithMeeting`, called like this:

```javascript
const result = await provisionUserWithMeeting(
  { email: 'newuser@example.com', firstName: 'John', lastName: 'Doe' },
  { topic: 'Onboarding Meeting', startTime: '2024-02-01T10:00:00Z', duration: 30 }
);
```